`BetaManagedAgentsURLMCPServerParams` and `BetaManagedAgentsMCPToolsetParams` are the two Claude PHP SDK classes that connect a Managed Agents agent to an MCP server. Both are in the `Anthropic\Beta\Agents` namespace. The first goes in `mcpServers` and declares the server's `name` and `url`. The second goes in `tools`, and its `mcpServerName` matches the declared `name`.

```php
use Anthropic\Beta\Agents\BetaManagedAgentsMCPToolsetParams;
use Anthropic\Beta\Agents\BetaManagedAgentsURLMCPServerParams;

$agent = $client->beta->agents->create(
    name: 'GitHub Assistant',
    model: 'claude-opus-5-6',
    mcpServers: [
        BetaManagedAgentsURLMCPServerParams::with(
            name: 'github',
            url: 'https://api.githubcopilot.com/mcp/',
        ),
    ],
    tools: [
        BetaManagedAgentsMCPToolsetParams::with(mcpServerName: 'github'),
    ],
);
```